# Decision Guide: Send, Wait or Keep Working?

Every agent in the Claude Cookbook's async multi-agent orchestration recipe (Python), whether it belongs to a fixed team or is an async subagent, carries the two `BASE_TOOLS`: `send_message` and `wait_for_message`. When you write prompts for such agents, the choices are as follows.

| Situation | Action |
|---|---|
| The agent has something a peer must see | Call `send_message` |
| The agent still has work of its own | Call the next work tool |
| The agent has nothing else to do | Call `wait_for_message` |

**Choosing `send_message`.** No other channel reaches a peer, since ordinary text in a turn is not forwarded. Both inputs are required, and one call can address several agents:

```python
{"recipient_ids": ["helper1", "helper2"], "content": "Draft is ready for review."}
```

`recipient_ids` must hold at least one string. Each recipient finds the message appended to its next tool result.

**Choosing to keep working.** A busy agent does not need to check for mail. Messages are attached automatically to the result of any other tool call. The shared hub does this in two steps: `Hub.drain(name)` empties the inbox, swaps in a new `asyncio.Event` and returns the structured messages, and `Hub.render(msgs)` formats them. The recipient sees text like this after its tool output:

```
[Messages received while you were working:]
<agent-message from="lead">
Draft is ready for review.
</agent-message>
```

**Choosing `wait_for_message`.** This tool takes no inputs and blocks until another agent sends something. It suits an idle agent, such as a helper that has reported its result and expects a reply. Calling it while work remains only stalls the agent, because the same messages would have arrived with the next tool result.